Handing a stopped Claude turn to a service that runs in another organization or workspace doesn't work on the Claude API, because only the organization and workspace that received the token for continuing the turn can use it. On Amazon Bedrock (`bedrock-mantle` or `bedrock-runtime`) the boundary is drawn differently: the AWS account replaces both. This boundary is the scope of the resumption token in the Resumable Messages beta. For an `available_on_other_model` token, the scope also includes the platform.